A new chat in unified Claude that opens with only a greeting usually begins on Sonnet 5.5 when the model picker is set to Auto, because no task has been stated yet. Where a task is present, complex work tends to land on a larger model and simple work on a smaller one. The member's default model serves as the fallback when no match can be made. These routing patterns belong to the model router, an Enterprise plan beta that selects among Haiku 5.5, Sonnet 5.5, and Opus 5.5.